**Claude Opus 4.6 works fine on our Google managed setup. Besides the model name, does the endpoint need to change for Claude Opus 5.6?**

It does if the endpoint is regional. On Claude Models on Google Cloud (Google managed), regional endpoints don't serve Claude Opus 5.6. Point your calls at a global or multi-region endpoint, and send this model ID:

```text
claude-opus-5-6
```

This endpoint step applies to migrations from Claude Opus 4.6, Claude Opus 4.5 and Claude Opus 4.1. Update the requests as well: coming from Opus 4.6, thinking is always on in Claude Opus 5.6, and the model rejects thinking budgets and sampling parameters.